**Runbook: quarterly model refresh on Claude Models on Google Cloud (Google managed)**

**Step 1: list the candidates.** The 5-series Agent Platform IDs are undated.

| Family | IDs |
| --- | --- |
| Claude Opus 5.6, 5.5, 5 | `claude-opus-5-6`, `claude-opus-5-5`, `claude-opus-5` |
| Claude Sonnet 5.6, 5.5, 5 | `claude-sonnet-5-6`, `claude-sonnet-5-5`, `claude-sonnet-5` |
| Claude Haiku 5.5 | `claude-haiku-5-5` |
| Claude Fable 5.2, 5.1, 5 | `claude-fable-5-2`, `claude-fable-5-1`, `claude-fable-5` |
| Claude Mythos 5.2, 5.1, 5 | `claude-mythos-5-2`, `claude-mythos-5-1`, `claude-mythos-5` |

**Step 2: filter by access.** All three Mythos versions in the table are under limited availability. Claude Mythos Preview, a research preview, goes to invited customers; Project Glasswing has more information. Claude Opus 5.6 returns a 403 error unless the project has data sharing turned on or zero data retention approved for that model.

**Step 3: migrate the code.** Open Claude Code in the project and let it move the code to a newer model:

```text
/claude-api migrate this project to the latest Claude Opus model
```

**Step 4: recheck feature dependencies.** This offering supports the Messages API, thinking, prompt caching, structured outputs, citations and tool use. Supported tools include computer use, browser use, Bash, text editor, memory and web search. Fast mode deserves attention after a model change, since it runs only on supported models. Resumable Messages is available in beta.

**Step 5: resolve unknowns.** When the application relies on some other feature, read that feature's page, which shows whether Claude Models on Google Cloud (Google managed) supports it. The features overview lists every feature.